Passive monitoring, as Anthropic's data team applies it to its Claude-based analytics agent, means continuously tracking two production signals. The first is the share of agent queries that resolve through the semantic layer, the governed layer of metric definitions that is the agent's default path. The second is the share of responses that use correction language, such as "that's the wrong table" or "you're missing the fraud filter." As the team described in June 2026, both signals feed a dashboard reviewed weekly alongside the offline eval pass rate.